# Worked example: upgrading a model on Microsoft Foundry

A tutoring app runs Claude Opus 5.5 on Microsoft Foundry (hosted on Azure). When a student changes subject, the app appends a message with `role` `"system"` to the `messages` array, so earlier turns still come from the prompt cache. The team wants to move to Claude Opus 5.6 and keep these mid-conversation system messages.

**Is the current setup supported?** It is. Azure-hosted Foundry offers the feature on Claude Opus 5.5, Claude Opus 5, Claude Opus 4.8, Claude Sonnet 5.6, Claude Sonnet 5.5 and Claude Haiku 5.5.

**Does a model swap keep it working?** It does not. Claude Opus 5.6 lacks the feature under Azure hosting, as do all Claude Fable and Claude Mythos models.

**Where does the target model have it?** Microsoft Foundry (hosted on Anthropic) covers those six models plus Claude Opus 5.6, Claude Fable 5.2, Claude Fable 5.1, Claude Fable 5, Claude Mythos 5.2, Claude Mythos 5.1 and Claude Mythos 5. Claude Models on Google Cloud (Google managed) covers the same thirteen.

**Does the API change?** Both Foundry hostings and Google-managed Google Cloud deliver the feature only through the Messages API, as does Amazon Bedrock (bedrock-runtime) via InvokeModel. Claude Platform on AWS adds Managed Agents.

**Which data terms describe the feature?** For `/v1/messages` requests with `role: "system"` messages, it is HIPAA eligible and eligible for zero data retention, the latter with restrictions for Covered Models.

The team can either switch to Anthropic-hosted Foundry for Claude Opus 5.6 or stay on Claude Opus 5.5 under Azure hosting.